**Q: Can the differentiation skill give my below-level readers a shorter, simpler copy of the passage? And what if a student can't access the text at all?**

The ELA rules in Anthropic's `k12-lesson-differentiation` skill forbid the simpler copy. Rule R6 says not to create a "below-level version" of a reading text by simplifying sentences or reducing length. When the text is truly inaccessible, for example because of a student's language status, the issue is flagged in the teacher plan as a separate ELD (English language development) consideration. It is not treated as a standard differentiation tier.

Writing follows similar logic. All tiers use the same prompt by default. The number of required examples or the structural support may vary, but the task must not.